A help desk lead named Ingrid is writing a note for staff who ask which actions make Claude pause for confirmation. She has been guessing from complaint tickets and wants an exact list.

Her Team plan organization added Claude's Microsoft 365 connector before November 9, 2026, so a default limit keeps users from choosing Always allow (use without asking) for 11 write tools in chat and Cowork:

- Outlook: send an email, forward an email, send a draft, set automatic replies
- Calendar: create, change, delete, or respond to an event
- Teams: send a chat message, post in a channel, reply in a channel

Starting a new Teams chat is not one of the 11 and can be set to Always allow. The same list applies on Enterprise plans. Anthropic will remove the limit on or after December 9, 2026, a change that excludes organizations that have enabled HIPAA.